A solo angel investor does most of her deal thinking in conversations with Claude. She wants company and people research available there too, and she asks where she can find something that adds it.

One option is Harmonic, a listing in the Claude marketplace on claude.com, at claude.com/marketplace/plugins/harmonic. Its tagline is "Discover, research, and enrich companies and people," which names the three things she is after and both kinds of subject she studies. The page carries an "Add to Claude" link that opens in a new tab, and that is how she would add it. Below a short description, the Harmonic page lists its tools, among them `enrich_company`, `enrich_person` and `search_companies_natural_language`, so she can check what it offers before adding it.